**Briefing: Agent Skills moves to the Agentic AI Foundation**

*What happened.* Anthropic announced on Oct 22, 2026 that it had donated Agent Skills to the Agentic AI Foundation. The news appeared in the claude.com changelog under the title "Agent Skills moves to the Agentic AI Foundation." Agent Skills is an open standard that gives agents specialized knowledge and workflows.

*Who received it.* The recipient, the Agentic AI Foundation, sits under the Linux Foundation. It is also the home of the Model Context Protocol, so after the donation Agent Skills and the Model Context Protocol are housed in the same place.

*What Anthropic says about vendors.* The announcement makes one claim about portability, in these words: "A skill you write for one agent isn't tied to one vendor." The statement is Anthropic's own, and it concerns the individual skills that people write under the standard.

*Names to keep straight.*

- Anthropic is the donor.
- Agent Skills is the open standard that was donated.
- The Agentic AI Foundation is the recipient.
- The Linux Foundation is the organization that the Agentic AI Foundation sits under.
- The Model Context Protocol shares its home with Agent Skills.